**How do I check that my rewritten Claude Sonnet 5 review prompt actually helped?**

*I changed our code-review prompt and the output looks longer, which feels better. Should I ship it on that basis?*

Measure it first. When tuning code-review prompts for Claude Sonnet 5, iterate against a subset of your evals or test cases and confirm that recall or F1 score improves. Recall is the fraction of real bugs that the review reports. F1 score combines recall with precision, the fraction of reports that are real bugs. Longer output alone tells you neither number. A subset is what the guidance calls for, so pick one, run each prompt revision for Claude Sonnet 5 against it, and compare the scores.